**What the computer toolset's `confirm` can see**

`confirm`, the approval callable of the beta computer toolset in the Claude Python and TypeScript SDKs, is given the tool and that tool's input. It is not given the screen. From inside `confirm`, completing a purchase or sending a message therefore appears as a plain `left_click`, `type` or `key` call. Since the callable can't see what is under the pointer, decide which tools require approval by looking at the applications Claude is able to reach on the desktop.